Dana operates a self-hosted Claude Code runner on a machine whose managed settings restrict login to her company's organization. Scripts in the runner's sessions call `claude -p`, and she wants those commands to use `--nested-model-access` despite the login restriction.

The setting for this is `allowNestedModelAccessUnderForceLogin`, a Boolean that is unset by default and requires Claude Code v2.1.327 or later. It lets `claude -p` commands in a self-hosted runner's sessions use `--nested-model-access` on a host whose managed settings set `forceLoginOrgUUID`, or set `forceLoginMethod` to `"claudeai"`. Dana sets it to `true` in the host's managed settings.

She should do that on runner hosts only. Any program on the machine can pose as the runner, so once the key is `true`, `forceLoginOrgUUID` and `forceLoginMethod` aren't a security boundary there.